`BetaRefusalFallbackMiddleware` is the Python SDK class that sets up client-side fallback (beta) for Claude. It takes a list of fallback models and goes into the `middleware` argument of `Anthropic`. A normal beta Messages call on that client is then covered: a refusal is retried on the listed model, and `response.model` shows which model served the request.

```python
from anthropic import Anthropic, BetaRefusalFallbackMiddleware

client = Anthropic(
    middleware=[
        BetaRefusalFallbackMiddleware([{"model": "claude-opus-4-8"}]),
    ],
)

response = client.beta.messages.create(
    model="claude-opus-5-5",
    max_tokens=1024,
    messages=[{"role": "user", "content": "How do I prevent buffer overflows in C?"}],
)
print("Served by", response.model)
```